**Do saved approvals apply to unattended scheduled runs?**

*User clicks Allow for all tasks on a plugin tool. Scheduled task fires overnight, nobody there. Does Claude Desktop on 3P use the tool?*

That depends on `mcpScheduledTaskApprovalLifetimeDays`. While the key is unset, a user's **Allow for all tasks** approval, which is saved on the device for one tool of a plugin's remote MCP server, also covers scheduled runs with nobody at the computer. The approval prompt tells the user so. Once an administrator sets the key to any value, scheduled runs don't use these approvals. An `"ask"` or `"blocked"` permission on the tool also keeps Claude from using the approval.